A site audit tool crawls thousands of pages, and the developer wants Claude to see partial findings before the crawl ends. Async tools on the Claude Messages API support this through progress updates, which report new output from a call that is still running. Anthropic's Python async tool loop tutorial sends none, so a loop copied from it needs two changes.

First, the code that waits for and collects results handles only calls that finish. Extend it to handle new output as well.

Second, change `add_results`, the helper that stores tool results in the conversation history, following the guidance titled "After a response that you leave out." The helper must distinguish a call's first running result from a progress update, and `status` can't settle that because it is identical in both. If the helper skips an update, keep that update's output and send no request.